**Worked example: a nightly tidy-up job that shares a store with live sessions**

A team runs a Python job each night against a Claude Managed Agents memory store (beta). The job trims stray whitespace from one memory and files it under `/archive/`. Agent sessions with `read_write` access may edit the same memory while the job runs.

*Step 1: read the current state.* The retrieve call, `GET /v1/memory_stores/{memory_store_id}/memories/{memory_id}`, gives the full content and always reflects the latest version. Older snapshots come only from the memory version endpoints, which this job does not need.

```python
mem = client.beta.memory_stores.memories.retrieve(
    memory_id,
    memory_store_id=store.id,
)
tidied = mem.content.strip()
```

*Step 2: write the edit conditionally.* Between the read and the write, a session could have changed the memory. The `precondition` parameter provides optimistic concurrency: the update takes effect only when the hash of the stored content still equals the hash that the job read.

```python
client.beta.memory_stores.memories.update(
    memory_id=mem.id,
    memory_store_id=store.id,
    content=tidied,
    precondition={"type": "content_sha256", "content_sha256": mem.content_sha256},
)
```

*Step 3: handle a mismatch.* If the hashes differ, the update is not applied and the session's write survives. The job goes back to step 1, computes `tidied` from the fresh content, and tries again with the new hash. Resending the earlier text and hash would not be working from the current state.

*Step 4: move the memory.* Giving update a new `path` renames the memory:

```python
client.beta.memory_stores.memories.update(
    mem.id,
    memory_store_id=store.id,
    path="/archive/2026_q1_formatting.md",
)
```

Update accepts `content`, `path`, or both, so an edit and a move can also travel in one call.